**What can still change after a Managed Agents session is created**

MCP credential references must be chosen when a Claude Managed Agents session is created: `vault_ids` is accepted only at creation, and the API rejects later requests that set it. An existing spend cap (`budget`) allows just two edits, changing it or removing it. Renaming the session (`title`), replacing its key-value pairs (`metadata`), and overriding its session-local tools or MCP servers (`agent.tools`, `agent.mcp_servers`) remain possible. All of these edits go through the session Update operation.